**Wrapping a Claude API session event in your own span (C#)**

Suppose a service has a step called `summarize_issues` that sends a `user.message` event to a session using the Anthropic C# SDK's beta `client.Beta.Sessions.Events.Send` method. For that step to appear as the enclosing OpenTelemetry span, open the span first and await the call inside it. Here `parameters` carries the event and `session.ID` identifies the session.

```csharp
var source = new ActivitySource("MyService");
using (source.StartActivity("summarize_issues"))
{
    await client.Beta.Sessions.Events.Send(session.ID, parameters);
}
```

The .NET type that creates the enclosing span is `ActivitySource`.